**Speed that comes at a price**

Not every second saved on the Claude API is free. A workload can finish sooner because more money is spent, because some capability is surrendered, or because some answers are given up. Changes that work through such an exchange are called tradeoffs, and the set consists of fast mode, effort, model choice, thinking off and limits on the longest task. Before adopting one, run the eval that measures the workload's results, since this kind of lever does not skip it.